Two questions come up when a Claude Platform team plans to have certain stored data encrypted with its own cloud key: who is allowed to set it up, and whether an API can do it. Setup takes the Organization Admin role. As for the API, adding the encryption key and attaching it are both possible through the Admin API on Claude Platform. The feature concerned is customer-managed encryption keys (CMEK).